Sofia, a front-end developer, added Anthropic's extension to Chrome and signed in with her personal account out of habit. In her Code session, Claude still can't reach the staging site in her browser, and she is hunting for a pairing button.

The account is the problem. For Claude Desktop on third-party (3P) to use Claude in Chrome, each user signs in to the extension with the same work account they use in Claude Desktop. Once Sofia does that, Claude Desktop connects to the extension automatically, and Claude can use that browser in her tasks and Code sessions.

This assumes that her organization is managed from the Enterprise Admin Console and that an admin has turned on **Enable for your team** on the **Claude in Chrome** page in **Organization settings** on claude.ai.